A backend engineer in his company's Claude Code pilot needs to rename a payment field across several files. He is uneasy about letting an AI agent edit that much code before he knows how it thinks. Claude Code's plan mode fits this moment. Pressing **Shift+Tab** cycles through Claude Code's permission modes, and he keeps pressing until he sees "plan." Then he describes the change. Claude lays out exactly what it intends to do before it touches a file, and nothing changes until he approves.

Anthropic's Claude Code communications kit, a set of draft rollout messages, recommends this step to pilot users for their first multi-file change. It calls plan mode the fastest way to calibrate how much to trust Claude.